**Using Claude Code as one step in a shell script**

Dmitri, a build engineer, keeps copying diffs into an interactive Claude Code session and pasting the summaries back into a script that depends on tools installed on his own server.

Headless mode, now also called non-interactive mode, removes the copying. The `-p` flag, short for `--print`, runs Claude Code as a one-shot command with no interactive UI. It reads standard in and writes standard out, so it pipes like any other shell tool:

```bash
claude -p "summarize the changes in this diff"
```

A cloud scheduled task, which runs a saved prompt on Anthropic's infrastructure, suits work that can run there. Dmitri's job needs his own environment and has logic wrapped around the run, and those are the two reasons to choose headless mode instead.